A URL that opens unexpectedly is one of the common iOS problems listed for Zoom Virtual Agent integrations, and its remedy has two parts. Paths that come through `_blank` or `window.open` get handled as separate cases. Explicit branching is also called for, and the place to write it is `decidePolicyForNavigationAction`. Both steps are given under "URL Opens Unexpectedly" in the iOS troubleshooting guide of the partner-built Zoom plugin, found in Anthropic's knowledge-work-plugins repository on GitHub.